**Q: Is "effort" on the Claude API just a dial for how long the model thinks?**

It covers more than thinking. Effort sets how many tokens a Claude model spends in total, across thinking, visible text and tool calls. How that spending divides among the three differs by model, so a level that mostly trims thinking on one Claude model may have a different mix of effects on another.

The setting also reaches beyond a single response. In an agent loop, where the model calls tools over several requests, changing the effort level usually changes the number of calls the task takes. When you test a new level on an agent, look at calls per task as well as tokens per call.